A research software engineer is tracing where one part of a trial forecast report got its content, and needs to know which files the summarizing agent opens before it writes.

In the Clinical Trial Forecast skill, in Anthropic's anthropics/life-sciences repository, that agent follows the integrator prompt, which maintains a cited synthesis for one report section. The prompt names three inputs:

- The current synthesis at `knowledge/{{section}}.md`, which may not exist yet.
- The extracted evidence at `topics/{{section}}/SECTION.md`.
- The new research answers, which are files under `research/{{iteration}}/`.

The double-braced names are template placeholders. The prompt lists the new answers on its own line:

```
New answer files: {{answer_files}}
```

If the engineer finds no file under `knowledge/` for a section, the prompt already allows for that case, and the extracted evidence and new answers remain as the other two inputs.